One engineering team may keep its code in GitHub, another in GitLab, and a third in some other version control system with an MCP server. To refer to any of these without naming one, the Engineering plugin in the anthropics/knowledge-work-plugins repository writes a placeholder in its files, in this case `~~source control`. The general form is `~~category`, and it stands in for the tool that the user connects in the named category.